**`runToolsEagerly` / `run_tools_eagerly` with `stream`**

`runToolsEagerly` (TypeScript) or `run_tools_eagerly` (Python), passed to the SDK tool runner together with `stream`, lets a browser or computer call begin while Claude's response is still streaming. By default, a turn's calls run after the response ends. Both toolsets are in beta.

```python
stream=True, run_tools_eagerly=True
```

```typescript
stream: true, runToolsEagerly: true
```

With `stream`, each pass through your loop over the runner yields a stream instead of a message. A started call can't be taken back. If the response is cut off, for example at `max_tokens`, or your loop stops early, the action still occurs and Claude never reads its result.